"Agent-loop hygiene" covers four Claude API levers: context editing, compaction, client-side pruning and subagents. Their shared job is to stop a long agent loop from compounding as results pile up in the conversation. They are relevant under one condition, namely a cost profile that shows deep loops with bulky, accumulating results. A short loop never triggers them, so building that machinery into it adds pure overhead.